**Q: We're handing a Claude key to a contractor for a week. Which settings shrink the damage if it ends up in the wrong hands?**

A: One control limits time and another limits place. For time, give the Developer API key an expiration when you create it in the Claude Console. The 7 days preset fits your case, and you can also choose 3 hours, 1 day, 30 days, or a custom date and time, within any maximum expiration policy your organization has. The expiration can't be changed afterward, and an expired key's requests return a 401 `authentication_error`.

For place, turn on IP allowlisting, which restricts where a leaked key works. IP allowlisting is in beta. If you suspect a leak before the week ends, disable or delete the key.